"Customer emails mentioning billing issues in the last week" identifies who wrote, the subject and a time range. "Emails from speakers about their session needs" is similarly concrete. Both work better than "find important emails," which leaves importance undefined. This is the way to phrase an inbox search for Claude with the Gmail integration enabled, because added context about what matters improves how well Claude separates relevant emails from the rest.